**Compose file audited: three allowed services, no banned settings. Cleared for the no-gap MCP tunnel change in Claude Enterprise?**

Not yet. The no-gap Docker Compose change, which starts a second Compose project before stopping the first, has four conditions, and your audit covered the two about the contents of `docker-compose.yaml`. Two more remain:

1. The tunnel must be below its tunnel client limit.
2. Your MCP servers must not use the first project's Docker network, because the new project gets a network of its own.

Both have to hold along with the file checks. If either one fails, deploy the change with a gap, which means the host takes no new requests until open calls end and the new tunnel client connects.